Security professionals who use Claude inside another company's product begin by contacting that platform, which is the route for linking an account and applying. They can seek either Defense Access or Red Team Access this way, since Specialized Access is not offered on third-party platforms powered by Claude. All three names refer to tiers of Anthropic's Cyber Verification Program (CVP).